The homepage hostname of a live Sign in with Claude app (beta) is tied to who can sign in. Add it, remove it, or alter it in the Claude Console, and access narrows to the app's test users until Anthropic gives approval. Small edits count: putting `www.` in front or moving to a different subdomain has the same effect. Restoring the earlier hostname is no remedy, because the limit stays in place after the value is changed back.